A developer at a bike-rental company keeps an architecture note for his customer-help agent, listing each API path the service calls beside the data terms attached to it. After adding automatic memory cleanup, he wants to know which paths the stated terms name.

The cleanup runs as a dream, a Claude Managed Agents job in research preview that builds a new memory store from an existing store and past session transcripts. Its data handling terms have two parts. Dreams are not eligible for zero data retention (ZDR), except for self-hosted Managed Agents under Legacy ZDR, and they are not eligible for HIPAA. Three endpoints are listed as applicable:

- `/v1/agents`
- `/v1/sessions`
- `/v1/environments`

He records both terms against those three paths. Beside `/v1/sessions` he adds that sessions are stateful resources whose transcripts persist until deleted.